A paralegal at a private company has inherited responsibility for subsidiary filings and wants to know where the list of deadlines lives, so that she can open it and read it herself. In Anthropic's claude-for-legal repository, the entity-compliance skill of the corporate-legal plugin keeps everything in one YAML file:

```
~/.claude/plugins/config/claude-for-legal/corporate-legal/entities/compliance-tracker.yaml
```

The skill calls this design lightweight: the tracker is a file the user owns, Claude updates it on command, and it gets exported when it needs sharing. Its header carries a warning she should read before trusting any date:

```yaml
# Disclaimer: deadlines are reference only — confirm with registered agent or Secretary of State
```

The warning exists because state filing requirements and due dates can change. Her dates still need confirmation from the registered agent or the relevant Secretary of State.